A controller at a consulting firm filters her cost report to Claude in Slack and assumes that it shows only what the firm's shared usage balance paid for. Then she notices that it includes private chats from a partner who linked his own Claude account.

That is how the filter works. In the beta cost endpoint of the Analytics API (`/v1/organizations/analytics/cost`, for Claude Enterprise organizations), `products[]=claude-tag` narrows the report to Claude Tag, meaning Claude's usage in Slack. It covers things such as work in channels and direct messages from members who haven't connected a Claude account. One-to-one DMs from members who have connected an account are billed to the sender's own seat, yet they are reported under `claude-tag` as well. The controller's filtered report therefore contains the partner's DMs even though his seat paid for them.